A founder who still does her own selling asks Claude about a manufacturer her company has never dealt with. The answer lists headcount, revenue range and technologies, and she wonders why it says nothing about how engaged the manufacturer is or how it scores.

The reason lies in where those fields came from. The account-research skill of the Common Room plugin, in Anthropic's knowledge-work-plugins repository, has Claude look up companies missing from the workspace in Prospector, which holds only companies outside the workspace. Prospector has no signals, scores or activity. The skill tells Claude not to infer any, so no engagement level gets guessed from the company's size or tech stack.

It also tells Claude to label those fields as Prospector and keep them separate from Common Room data, which lets the founder see which details came from her workspace and which did not.